Every time Priya asks Claude about her company's appliance manuals, she pastes the whole stack of documents into the chat, and the conversation fills up after a few questions. As a customer support lead she needs those manuals all week. A Claude project fits this better. Projects use retrieval-augmented generation (RAG), which means that only the relevant content is loaded into the context window, the amount of information Claude can work with in a single chat. Because the window holds just the material that matters for the question, Claude can work with larger amounts of information more efficiently. Priya should add the manuals to a project as files and ask her questions there. The window's fixed size for her plan stays the same; the project makes better use of it.